**Decision guide: may a US-specific path run in the Small Business plugin?**

Anthropic's Small Business plugin is treated as global by its currency and locale rule. US dollars, a calendar year and US tax law are assumed only when the business context, the stored block that includes a `Country` field, says the business is in the US. These questions decide whether a US path goes ahead.

**Is the flow scoped to the US?** Today that covers `tax-season-organizer` and `/tax-prep` (US federal estimates and 1099s), the US federal and state portals that `grant-rfp-writer` uses as opportunity sources, the US forms on `hiring-screener`'s onboarding paperwork list, and `job-post-builder`'s offer letter (US employment terms, with a jurisdiction disclaimer already attached).

**Is the country unknown?** Do not guess it from the accounting vendor, because QuickBooks does not imply American and Xero does not imply Australian. Read the record, or ask one time: "Which country is the business in, and what currency do you invoice in?" Save the answer so the question never recurs, but do not hold up the deliverable if a mid-task owner prefers to store it later.

**Is `Country` US?** The path can run. A legal threshold still names its law, so a skill applying the 1099-NEC 600 line states that it is US federal law. The 15 September federal estimated-tax deadline may appear on this path and no other.

**Is `Country` something else?** Say in one line that the path was built for another country, state what the skill can still do, and stop the country-specific math. Never label a US calculation on a non-US business an estimate, as the rule exists to prevent a confidently labelled wrong tax number. The 600 line does not carry over either, since there is no generic "contractor threshold."